`tags.claude_project[key]` and `tags[claude_project][key][]=value` look alike but are separate forms in the Usage and Cost Analytics API's project tag beta (`analytics-usage-cost-2026-08-24`). The first, with a dot after `tags`, is a value for `group_by[]`. The second, with a bracket after `tags`, is a filter:

```
group_by[]=tags.claude_project[cost_code]
tags[claude_project][cost_code][]=CC-4410
```

Both contain brackets, so a cURL command needs the `-g` option to send them as written.